"I type a question, Claude answers, and that's all I know how to do with it," says Amina, a grant writer at a literacy nonprofit. She wants to know what the next step is and to see it applied to work that resembles hers.

Anthropic's webinar "Claude for Nonprofits: Moving Your Workflow Beyond Chat" takes up that question. Described by Anthropic as a live, hands-on session, it names three things as what comes after chat: Projects, Skills and Connectors. It suits Amina because these are shown on real nonprofit workflows.

The session is offered on demand, so she can watch it between deadlines. She can find it on Anthropic's page of nonprofit resources, claude.com/resources/nonprofit, where it carries the tags Claude for Nonprofits and Claude apps.